Disk alerts annoy Hyun-woo, who administers servers for a small robotics company. His proxy upgrade went smoothly, the health checks passed, and he is about to delete the previous versions to free some space.

With Claude Code's self-hosted Agent Proxy, passing checks are not yet the signal to clean up. Both the old Claude Code and the old proxy version should stay on disk until a runner's session has worked through the updated proxy. A `200` from `/readyz` and check marks from `claude self-hosted-agent-proxy doctor` don't replace that real session.

The two old pieces belong together, since each Claude Code version pins one proxy version. Rolling back an update is the one case in which the Agent Proxy may move to an older Claude Code. Hyun-woo holds his cleanup until a session has worked through the new version.